Event-driven coordination is one of the collaborative multi-agent patterns in Anthropic's "Building Effective AI Agents" guide. It uses events as a shared language among AI agents. Each event acts as a structured update, and these updates enable the agents to interpret instructions, share context and coordinate tasks. The pattern belongs to the family of collaborative systems, in which agents work as autonomous peers and are not directed by a central supervisor.